After seeing that the newer Fable model has lower token prices, the maintainer of a genealogy research tool wants to switch. His Python code calls Claude Fable 5.1 on the Claude API, and he needs the exact string to type.

The model ID for Claude Fable 5.2 is `claude-fable-5-2`, which replaces `claude-fable-5-1`:

```python
model = "claude-fable-5-1"  # Before
model = "claude-fable-5-2"  # After
```

Base input drops from $10 to $8 USD per million tokens, and output from $50 to $40. The same ID applies on Claude Platform on AWS, Google Cloud and Microsoft Foundry, while Amazon Bedrock takes an inference profile ID such as `global.anthropic.claude-fable-5-2`.

Changing the ID is only the first step. He still has to review history edits, model switches, computer use and the advisor tool, and then rerun his evals.